**Importing Claude Desktop MCP servers under WSL: what gets skipped**

Someone bringing MCP server definitions from Claude Desktop into Claude Code under the Windows Subsystem for Linux (WSL) may find that some servers are left behind. Since Claude Code 2.1.333, a server is not imported there if its values resemble Windows paths or rely on variables that are unset, and the user is told its name. The same release made the import report the config file being read. All of this is the WSL behavior of the command `claude mcp add-from-claude-desktop`.